Which namespace deserves an organization's usual Kubernetes Secret protections after an MCP tunnel (research preview on Claude Platform) is installed with programmatic access? The release namespace, because it stores the tunnel token and TLS private keys. The Workload Identity Federation settings under `api.wif.*` are not the concern, even though Helm's release history retains them, since they only identify things. The object that holds the sensitive material is the one created by the chart's setup component, the `mcp-tunnel` Secret.